Late in a sprint, Owen wants his inventory add-on to reach his company's server without any sign-in step. His shortcut is to paste his own API key into the settings file next to the server's address and commit it.

Owen should not do that in a Claude plugin. The file in question is `.mcp.json`, which sits at the plugin root and references a remote MCP server. API keys and other secrets must never go in it, because every person who installs the plugin receives its files, and his key would go out with them. The entry only needs to point at the server:

```json
{
  "mcpServers": {
    "inventory": {
      "type": "http",
      "url": "https://mcp.example.com/mcp"
    }
  }
}
```

The URL is a placeholder for his own server's. On claude.ai and in Cowork, users sign in through the server's OAuth flow from the plugin's **Connectors** tab.